Farmers get rainfall spreadsheets through an agent that downloads them from weather-station sites. Small files finish instantly, so the developer's code logs both a start and a finish for one click, and quiet steps send an empty event list. Both patterns get rejected.

The agent runs the Claude API's browser use tool (`browser_toolset_20260801`) on `claude-opus-5`. Events go in `state_changes` within the `browser_state` block of a result. The API returns `invalid_request_error` for an empty `state_changes` array, a `tab_opened` whose `tab_id` is missing from `tabs`, two changes for one `download_id`, and a field that the entry's `type` doesn't declare.

A download that starts and finishes during one call reports only its completion:

```json
"state_changes": [
  { "type": "download_completed", "download_id": "dl-1", "url": "https://example.com/pricing/price-list.csv" }
]
```

With nothing to report, omit the `state_changes` field or the whole block, and never send an empty value.